**Two file-path changes for Claude in Chrome in Claude Code 2.1.211**

File paths figured in both Claude in Chrome entries of the Claude Code 2.1.211 changelog. For uploads, the release hardened file-upload path validation. For screenshots, it made it possible to get the captured image written to disk, with the path returned to the caller. That second behavior belongs to the screenshot-action option `save_to_disk`, which had previously had no effect at all.